Marcus runs infrastructure for a university lab whose login system uses certificates from the campus's own certificate authority. He deploys the server that will sign researchers in to Claude Code. The log shows `config.load`, then an OIDC discovery error, and the pod exits.

Claude apps gateway signs users in through an OpenID Connect (OIDC) identity provider named in `oidc.issuer`. A discovery error after `config.load` has two possible causes: the issuer is unreachable, or its TLS chain isn't trusted.

Marcus first confirms that the issuer can be reached from the pod itself and that it serves `/.well-known/openid-configuration`. If both checks pass, trust is the remaining suspect. The campus certificate authority is a private PKI, so he sets `oidc.ca_cert_pem` in `gateway.yaml` and restarts the gateway.